RuntimeClass, a Kubernetes resource, determines both the runtime and the nodes for sandbox pods in self-hosted Claude Managed Agents. Creating and using one for `runc`, the standard container runtime, takes four steps:

1. Reserve the sandbox nodes.
2. Create the RuntimeClass.
3. Name the class in `cma-values.yaml`, the sandbox values file.
4. Install or update the sandbox chart.

Agents' commands share the node's kernel under `runc`, so Anthropic recommends gVisor or Kata where nodes can run them.